A genealogy app sends Claude through online archive indexes. Its `while True` loop has no upper bound, and it forgets to record Claude's own replies in the conversation.

For the browser toolset in the Anthropic Python SDK (beta), a loop without the SDK's tool runner has a fixed shape. Each turn sends a request, appends the assistant content, and breaks when no toolset calls are present. Otherwise it handles the calls in order and appends the results as a `user` message. Anthropic's example caps this at `MAX_TURNS = 10`. Below, `browser` is the driver that operates the browser, and `answer_in_order` is the app's own helper, which runs calls until the first failure and answers the rest without running them.

```python
for _ in range(MAX_TURNS):
    response = client.beta.messages.create(
        model="claude-opus-5-6",
        max_tokens=1024,
        tools=[browser],
        messages=messages,
    )
    messages.append({"role": "assistant", "content": response.content})
    calls = [
        block
        for block in response.content
        if block.type == "tool_use" and block.toolset_name == browser.toolset_name
    ]
    if not calls:
        break
    results = answer_in_order(calls)
    messages.append({"role": "user", "content": results})
```